Priya asked Claude to fill in forms in a desktop scheduling program, and her other windows vanished while it worked. This is expected behavior for computer use, the Claude Desktop Code tab feature that controls the screen on macOS and Windows. It is available on Pro, Max, and Ultra plans and in public beta for Team and Enterprise.

Whenever computer use isn't running in the background, Claude hides the other windows so that it interacts with only the approved app. The hidden windows come back when Claude finishes. That restoration is governed by **Unhide apps when Claude finishes**, in the **Computer use** section under **Settings > Capabilities**, and turning it off stops the windows from being restored. Background operation in approved apps is possible on macOS 15 or later, and on Windows with a Pro, Max, or Ultra plan.